**Which headers for EFS storage calls with cURL?**

*Raw cURL, Admin API, customer-owned storage on S3. What headers do I send?*

Each request for customer-owned storage in Enterprise Frontier Safeguards (EFS, beta) carries a version header, a beta header, and a bearer token:

```
anthropic-version: 2026-10-21
anthropic-beta: efs-2026-10-01
authorization: Bearer $ANTHROPIC_AUTH_TOKEN
```

The version value is `2026-10-21` and the beta value is `efs-2026-10-01`. The last line assumes that your access token is stored in the `ANTHROPIC_AUTH_TOKEN` environment variable and that your shell expands it. That token needs the `org:admin` scope, and the account behind it must have the admin role. Because the token is short-lived, get a new one whenever a request returns a 401 error.